In a laundromat chain's ticket tracker, one issue says "restart the stack" and another says "add redundancy to the tunnel deployment". The developer picking them up for the machine-status assistant suspects they describe two different systems.

They describe one. In MCP tunnels on Claude Platform (research preview, access by request), which connect Claude to private MCP (Model Context Protocol) servers, the canonical term is **tunnel stack**. It means two containers run inside your network: the proxy, which routes requests, and cloudflared, which dials out to the tunnel edge. "The stack", "the MCP tunnel stack", "the tunnel deployment" and "your deployment" are all aliases for it.

For the redundancy ticket, the rule is that one stack serves one tunnel, and the stack can be replicated across hosts for availability. The developer runs the same proxy and cloudflared pair on an additional host.